**From nothing to host to three additions**

Cloud environment users of Claude Managed Agents (beta) operate nothing. Moving tools onto your own infrastructure creates three needs: a program to execute bash and file tool calls, a way for that program to authenticate, and something for new sessions and deployments to reference. The worker that you run meets the first. An environment key generated in the Claude Console meets the second, except on Claude Models on Google Cloud (Anthropic managed) and Claude Platform on AWS, where the worker uses platform credentials. The third is a `self_hosted` environment.